**Q: Quick check: in the 3-statement-model skill of anthropics/financial-services, a current ratio and a quick ratio share the same color cutoffs, so 1.2x is green for both?**

They do not share cutoffs. Under the skill's formatting reference, 1.2x is green for the Quick Ratio but yellow for the Current Ratio.

- Current Ratio is green above 1.5x, yellow from 1.0x to 1.5x and red below 1.0x.
- Quick Ratio is green above 1.0x, yellow from 0.75x to 1.0x and red below 0.75x.
- Interest Coverage is green above 4.0x, yellow from 2.5x to 4.0x and red below 2.5x.

For these coverage and liquidity metrics, higher values are green and lower values are red. The "x" suffix marks a multiple.